**Q: The service behind my MCP server wants a key and a secret instead of a Bearer token. Can a Claude Code plugin send those?**

It can. The plugin-dev toolkit's mcp-integration authentication reference presents API keys as an alternative to Bearer tokens, often sent in custom headers. They go in the server's `headers` object (placeholder URL):

```json
{
  "api": {
    "type": "http",
    "url": "https://api.example.com/mcp",
    "headers": {
      "X-API-Key": "${API_KEY}",
      "X-API-Secret": "${API_SECRET}"
    }
  }
}
```

Services may also define their own authentication headers. The reference's example fills `X-Auth-Token` from `${AUTH_TOKEN}`, `X-User-ID` from `${USER_ID}` and `X-Tenant-ID` from `${TENANT_ID}`, using environment variables the same way.